**Q: Could someone show a full Python example? I want Claude Opus 5.5 in fast mode, with the SDK switching to another model at normal speed on a refusal.**

Add `BetaRefusalFallbackMiddleware` to the client for client-side fallback, and give the entry a `speed` of `None`:

```python
from anthropic import Anthropic, BetaRefusalFallbackMiddleware

client = Anthropic(
    middleware=[
        BetaRefusalFallbackMiddleware([{"model": "claude-opus-4-8", "speed": None}]),
    ],
)

response = client.beta.messages.create(
    model="claude-opus-5-5",
    max_tokens=1024,
    speed="fast",
    messages=[{"role": "user", "content": "How do I prevent buffer overflows in C?"}],
)
print("Served by", response.model)
```

The first call goes to Claude Opus 5.5 with `speed="fast"`. If it is refused, the middleware sends the request to Claude Opus 4.8, and `None` strips `speed` so that the retry runs at standard speed. Read `response.model` to learn which model served the response.